**Q: I've built voice products for years, and latency always came first. Was response speed also Yoodli's top priority for its roleplays?**

No. Latency, the delay before the AI responds, did matter for Yoodli, since its product is built around real-time conversation. But CTO Derek Sessions and his team found that conversational intelligence mattered even more. Anthropic's case study on Yoodli, an AI sales roleplay platform built on Claude, explains the reason: experienced professionals stop taking the exercise seriously when the AI persona they are practicing against falls short. Three failures cause that reaction. The persona drifts out of character, it gives unrealistic objections, or it responds with generic answers.